**Where in the response do I see code execution usage?**

Look in the `usage` object of the Claude Messages API response. Code execution tool usage is reported under `usage.server_tool_use.code_execution_requests`, with `server_tool_use` sitting next to `input_tokens` and `output_tokens`:

```json
{
  "usage": {
    "input_tokens": 105,
    "output_tokens": 239,
    "server_tool_use": {
      "code_execution_requests": 1
    }
  }
}
```

In this example the response used 105 input tokens and 239 output tokens and recorded one code execution request. Note the nesting: the field is inside `server_tool_use`, so it isn't found at the top level of `usage`. If you already log token counts for each response, you can read this value from the same object.